**I'm building a staged workflow: Claude researches first and may publish only after approval. All the tools exist from day one. What's the clean way to gate them?**

List every tool in `tools` on the first Claude API request, and put `defer_loading: true` on the ones for later stages, keeping at least one tool non-deferred. When approval comes, append a system message that names the tool in a `tool_addition` block:

```json
{
  "role": "system",
  "content": [
    {
      "type": "tool_addition",
      "tool": { "type": "tool_reference", "name": "publish_report" }
    }
  ]
}
```

To withdraw a tool, name it in a `tool_removal` block of a system message. Both need a beta header, either `inline-tools-2026-09-15` or `mid-conversation-tool-changes-2026-07-01`. Because `tools` never changes, models with preserved thinking keep their earlier thinking valid. Leave each system message in place on later requests.